The Code Modernization plugin makes its large runs resumable on Claude Code builds that have the Workflow tool. A stopped run resumes in the same session with its run ID, and agents that had already finished replay from the journal. The `extract-rules` step, which extracts business rules, shards its work by module and asks before a big run.